**Two negative tests, two status codes**

To test a client for sessions that run on users' machines, a developer at a ski resort sends the ID `test123` and expects "not found". The test fails with a 400.

The Claude Compliance API calls these local sessions, and their IDs are `clls_` identifiers. Two endpoints take such an ID:

```text
GET /v1/compliance/apps/sessions/local/{session_id}
GET /v1/compliance/apps/sessions/local/{session_id}/messages
```

Both return 404 `Local session not found.`, with type `not_found_error`, when the ID matches no local session that the API can read. An ID that is not a well-formed `clls_` identifier gets 400 Bad Request instead, which is what happened to `test123`.

The suite needs two cases: a malformed value that expects 400, and a well-formed but unknown `clls_` ID that expects 404. In production code, a 400 of this kind means that the request must be fixed before it is resent.